A site reliability engineer inherited a ticket that read, roughly, "figure out what image the gateway runs in on Google Cloud." He opened the Claude Gateway on Google Cloud example, which is the `examples/gateway/gcp` directory of the anthropics/claude-code repository, and looked for the file responsible. It is the `Dockerfile`, whose stated purpose is "Runtime image for the `claude gateway` binary".

That told him where to look and what the image is for: the `Dockerfile` defines the image in which the `claude gateway` binary runs. The surrounding example deploys on Cloud Run or GKE and uses Agent Platform (formerly Vertex AI) as the upstream. Since the directory is offered as a working example rather than a supported production deployment, the `Dockerfile` is one of the files he was expected to adapt to his own environment.